**Timeline: one session, four custom tool calls**

An agent in Claude Managed Agents (beta) manages warehouse stock through a custom tool named `adjust_inventory`, which has the `auto` permission policy. Under `auto`, the server chooses whether to allow each call, deny it, or ask you. A custom tool executes in your application, so your code reads `evaluated_permission` on every `agent.custom_tool_use` event before doing any work. Java and PHP spell the field `evaluatedPermission`, and C# and Go spell it `EvaluatedPermission`.

*First call: `allow`.* The application runs `adjust_inventory` and sends the custom tool result to the session.

*Second call: `ask`.* Nothing runs yet. An operator reviews the request and approves it, and the application sends the confirmation with the Python SDK:

```python
client.beta.sessions.events.send(
    "sesn_011CZkZAtmR3yMPDzynEDxu7",
    events=[
        {
            "type": "user.tool_confirmation",
            "tool_use_id": "sevt_011CZkZbMpR8aS3Wtv5Yq2Ln",
            "result": "allow",
        },
    ],
)
```

Only after approving does it execute the tool and send the result. Had the operator refused, the application would have sent `"result": "deny"` and left the tool unexecuted.

*Third call: `deny`.* The application skips it. The agent gets a tool result stating that the call was denied.

*Fourth call: `allow`, followed by an interrupt.* The session event stream is the channel for sending events, streaming responses, and interrupting or redirecting a session while it runs. The operator uses it to interrupt, and the call closes while it is still in the application's work queue. A call that closed before the application ran it is skipped, even though its permission was `allow`.